`./my-agent/` is the folder where Anthropic's launch-your-agent skill puts the output of its founder interview for Claude Managed Agents. It holds `build-sheet.json` (every primitive decision with rationale), `agent.json`/`agent.yaml` (agent config), `environment.json` (packages, networking), `outcome.md` (the rubric), `kickoff.json` (the `user.define_outcome` or `user.message` event payload), `deployment.json` (cron schedule and initial events, only for scheduled agents) and `launch.sh`/`LAUNCH.md` (the create calls in order). As objects are created, `IDS.env` accumulates `AGENT_ID`, `AGENT_VERSION`, `ENV_ID`, `SESSION_ID`, `MEMSTORE_ID`, `VAULT_ID` and `DEPLOYMENT_ID`.